Five fields make up a `github_repository` entry in Claude Managed Agents (beta). The required ones are `type`, `url` (the GitHub repository URL) and `authorization_token` (a GitHub Personal Access Token). The optional ones are `mount_path` and `checkout`. Leaving out both optional fields clones the repository's default branch to `/workspace/<repo-name>`. This minimal TypeScript entry places the default branch at `/workspace/repo`:

```ts
{
  type: 'github_repository',
  url: 'https://github.com/owner/repo',
  authorization_token: process.env.GITHUB_TOKEN,
}
```